# A Front-to-Back Tour of the Finished Client Report

The `client-report` skill in Anthropic's anthropics/financial-services repository delivers a firm-branded PDF that runs 8-12 pages. A Word document accompanies it for customization, and an Excel data appendix can be added as an option. The report has nine parts, which a reader meets in the following order.

**Opening.** The cover page shows the client name, the period and the firm logo. A one-page executive summary comes next.

**Numbers.** The performance summary takes 1-2 pages. The allocation overview with charts occupies one page, and holdings detail fills another 1-2 pages.

**Commentary.** Market commentary is given one page as the sixth part.

**Activity.** The seventh part is a one-page activity summary. Here the client sees which trades were executed during the period, what was contributed and withdrawn, the dividends and interest received, the fees charged, and any rebalancing activity.

**Planning.** Planning notes, also one page, form the eighth part. They report progress toward the client's financial goals, with retirement and education given as examples. They also set out any plan changes or recommendations, list upcoming action items, and state the next review date.

**Close.** The report ends with one page of disclosures and disclaimers.

Among the eight parts after the cover, only the performance summary and holdings detail are allowed a range of 1-2 pages, and the other six are each set at one page.